Before rewriting prompts for an agent that has drifted toward one tool call per turn, look at how its loop appends tool output. A loop on the Claude API that adds a new user message after each finished tool builds a history that "teaches" a model such as `claude-sonnet-5-6` to steer away from parallel calls. Collecting a turn's results and sending them in one user message corrects this (for async tools, only each call's first block is collected). The problem is incorrect tool result formatting, the most frequent reason parallel tool calls go missing.